claude-code-action-coc@anthropic.com is the reporting address given in the Code of Conduct of Anthropic's anthropics/claude-code-action repository. Instances of abusive, harassing or otherwise unacceptable behavior may be reported there to the community leaders responsible for enforcement. The Code of Conduct states that all complaints will be reviewed and investigated promptly and fairly, and it obligates all community leaders to respect the privacy and security of the reporter of any incident.